**Leaving a cease-and-desist letter unanswered**

Even a recipient who sends no reply must put a legal hold in place. Staying silent suits a frivolous claim from a sender with no apparent ability to sue and a deadline that carries no legal consequence. Two risks remain: in some contexts the silence can be treated as non-denial, and the sender may file. These conditions and warnings make up option D, "Ignore (and preserve)," in the cease-desist skill of the ip-legal plugin, published in Anthropic's claude-for-legal repository.